A platform engineer at an insurance company hosts the internal plugin catalog on the same gateway that Claude Desktop sends its model requests through. She does not want to issue and distribute a second secret merely so the app can download the catalog.

In a third-party (3P) deployment she can reuse what the app already holds. Claude Desktop v1.32352.0 (2026-08-17) added `inferenceCredential` as a `credentialKind` for `allowedPluginMarketplaces`, the beta setting for admin-configured plugin marketplaces. It applies to a `url` marketplace, meaning a hosted `marketplace.json` that delivers plugins as zip archives over HTTPS. When that marketplace is hosted on the inference gateway, it is fetched with the same credential the app already uses for inference.

On her `url` marketplace entry she sets:

```
credentialKind: "inferenceCredential"
```